**Locating page elements by description in the Claude browser toolset**

Up to 20 matching elements, supplied with element references, come back when a page element is described in plain language through the browser toolset of the Claude Messages API. A phrase such as "add to cart button" or "search bar" serves as the description, passed as the string `query`, and an optional `tab_id` may accompany it. The action that performs this lookup is named `find`, and its input type is `BrowserFindInput`.

```json
{"query": "add to cart button"}
```